**Priority Tier and the Admin API's reports**

Priority Tier is billed under a different model from the costs that Anthropic's Admin Cost API reports. For that reason, Priority Tier costs never appear in the cost endpoint, `cost_report`. The usage endpoint, `usage_report/messages` (the Messages Usage API, which returns token counts), does let you track Priority Tier usage. It doesn't give you the costs of that usage, so the Admin API shows how much Priority Tier was used but not what it cost.